"Explain the reasoning" is a rule in the skill authoring reference (`skill_authoring.md`) of Anthropic's Small Business plugin. It holds that a skill saying "always check X" gets followed literally and breaks on the edge case. A skill saying "check X, because Y happens otherwise" gets handled sensibly when the situation is slightly different. The plugin's step template reflects this, asking authors to explain why wherever the reason isn't obvious.